A treasury analyst finds her cash flow tab hard to scan. Dozens of lines look alike, and the ending cash figure gets lost at the bottom.

For the Cash Flow Statement tab, the 3-statement-model skill in Anthropic's anthropics/financial-services repository lists six rows whose numbers should be bold. They are Cash Generated from Operations Before Working Capital Changes, Total Working Capital Changes, Net Cash Generated from Operations, Net Cash Flow from Investing Activities, Net Cash Flow from Financing Activities and Closing Cash Balance.

The skill's formatting reference asks for bold on totals and subtotals so that aggregated figures stand apart from individual line items. It also describes its list as non-exhaustive, so if she has built a further summary row into the tab, that row is bolded as well.